**Keeping an agent from approving its own calls in Claude Managed Agents**

An approval step loses its purpose if the agent's script can grant the approval. In Claude Managed Agents sessions created with async tools, that becomes possible when the script can reach certain credentials. Preventing it takes two measures. First, on a self-hosted worker, isolate tool execution from the cloud metadata server and from the worker's AWS or Google Cloud credentials, since those let a script confirm its own call. Second, withhold from the agent the two Claude credentials that have this effect: a Claude API access token and a Developer API key.